**sandbox-runtime: filesystem restrictions and configuration**

sandbox-runtime, Anthropic's container-free isolation tool for Claude Code and Agent SDK agents, controls file access with primitives from the operating system. It uses `bubblewrap` on Linux and `sandbox-exec` on macOS. Through them it applies two path-based lists: a write allowlist, naming where writing is permitted, and a read deny list, naming what can't be read. Its configuration consists of JSON-based lists of domains and filesystem paths.